Rosalind runs back-office tooling for a housewares retailer. She rewrote the written guidance her hosted staff assistant follows for a task, and she wonders whether she has to copy it somewhere else before it takes effect.

In the anthropics/commerce-agents repository she does not. The merchant agent's Managed Agents manifest, `merchant-agent/managed-agents/merchant-agent/agent.yaml`, is the file that defines the Anthropic-hosted agent, and it references the shared `../../skills/` directory. Because it points at that directory, an edit to a skill reaches the hosted agent at the next deploy.

So Rosalind edits the skill where it lives and deploys again. The deploy script is a dry run by default; the live run uploads the five skills, creates the agent, and prints its id:

```bash
export ANTHROPIC_API_KEY=<API_KEY>
export MERCHANT_MCP_URL=https://<YOUR_HOST>/mcp
scripts/deploy_managed_agent.sh merchant-agent/managed-agents/merchant-agent --live
```